The `safety:` lines from the compute engine (described under `lockout` in `compute-engine.md`) open the Today panel of the morning-plant-pulse dashboard in Anthropic's Claude for Manufacturing plugin. Safety-flagged diagnosis records follow them when any exist, and both sit above everything else, even the freshness banner. Next, when there are any, come records marked "Blocked — safety status unknown". Each is listed with its asset, start time and reason, and each is held out of both downtime rankings, the totals and the pricing.